**Code review: adding Claude Code project rules**

The pull request moves instructions out of `.claude/CLAUDE.md` and into rules, the markdown instruction files that Claude Code reads from `.claude/rules/`:

```text
.claude/
├── CLAUDE.md
└── rules/
    ├── misc.md
    ├── release-steps.md
    └── backend/
        └── api-design.md
```

It also adds this line to `.claude/CLAUDE.md`:

```markdown
<!-- Rules were split out of this file; see .claude/rules/ -->
```

**On `misc.md`:** Please split and rename this. Each rule file should cover one topic under a descriptive filename. The test conventions in here would fit a `testing.md`.

**On `backend/api-design.md`:** Approved. Claude Code discovers all `.md` files under `.claude/rules/` recursively, so subdirectories such as `backend/` or `frontend/` work for organizing rules. The file has no `paths` frontmatter, the field that scopes a rule to matching files, so it loads at launch with the same priority as `.claude/CLAUDE.md`. A folder inside `rules/` is not the same as a project subdirectory that has its own `.claude/rules/`; files in the latter load on demand, like that subdirectory's CLAUDE.md.

**On `release-steps.md`:** This is a task-specific procedure, and rules load into context every session or when matching files are opened. Make it a skill. Skills load only when someone invokes them or when Claude determines they're relevant to the prompt.

**On the comment in `.claude/CLAUDE.md`:** Fine as written. Block-level HTML comments are stripped from CLAUDE.md files before the content reaches Claude's context, so this note costs no context tokens. Keep it outside code blocks, where comments are preserved. It will still show when the file is opened directly with the Read tool.